**What's this `.claude` folder in the repo I just cloned?**

*I'm new to Claude Code. There's a `.claude/` at the top of the project, and I also noticed one in my home directory. Is one of them a leftover?*

Neither is a leftover; they serve different scopes. The `.claude/` directory at a project's root is where Claude Code looks for configuration belonging to that project: settings, hooks, skills, subagents, and rules. The one in your home directory, `~/.claude/`, holds your user-level defaults. Put configuration meant for this particular repository in its `.claude/` directory, and keep your personal defaults under `~/.claude/`.